Typing is not the only way to give Claude a prompt inside Microsoft 365 apps. A person who would rather say a request aloud than key it in can speak it. In Claude for M365, the add-ins that bring Claude into Excel, PowerPoint, Word, and Outlook, the feature that provides spoken prompts is called Dictation.